**Webhooks plus an optional offline review**

Webhooks provide the recommended alerts for Claude Managed Agents (beta) sessions. Set them to alert on three occasions: a session goes idle, reaches its budget, or terminates. An idle alert should come with a check of why the session went idle. An offline review job is an optional addition that you run yourself on a schedule. It reads the events of each session that went idle or terminated.